**Several self-hosted Managed Agents sessions share one disk on our host. Does Anthropic keep their `/mnt/memory/` files apart?**

No. Permissions and isolation between sessions that share a filesystem are your responsibility. A memory store itself stays hosted by Anthropic, with version history, but the working copy under `/mnt/memory/` belongs to you for the duration of the session.

Cleanup has a gap to plan for. The worker deletes the working copy on teardown, but a worker that gets killed leaves it behind on your disk.

This applies to the SDK `EnvironmentWorker` in Python, TypeScript and Go, which downloads each store and syncs it on an interval. The `ant` CLI worker doesn't mount memory stores, and self-hosted sessions can't use them on Claude Platform on AWS or Claude Models on Google Cloud (Anthropic managed).